**Streaming a thread with a gcloud access token**

An access token printed by `gcloud auth application-default print-access-token` authorizes a request for a Managed Agents thread's events:

```bash
curl https://claude.googleapis.com/v1/projects/$ANTHROPIC_GOOGLE_CLOUD_PROJECT/locations/global/workspaces/$ANTHROPIC_GOOGLE_CLOUD_WORKSPACE_ID/invoke/v1/sessions/$SESSION_ID/threads/$THREAD_ID/stream \
    -H 'anthropic-version: 2026-10-21' \
    -H 'anthropic-beta: managed-agents-2026-04-01' \
    -H "Authorization: Bearer $(gcloud auth application-default print-access-token)"
```

The path lists the project, the `global` location and the workspace ID, then `/invoke`, and then the usual session and thread segments. That URL is how the beta Stream Session Thread Events endpoint is called on Google Cloud (Anthropic managed).